**Q: With "Credit" in the name, I assumed the Morningstar Credit Analytics connector for Claude covers only credit. We also look at funds and stocks on my desk, so I'd written it off. Was I wrong?**

Going by Morningstar's description, the coverage is wider than the name suggests. The tagline in the Claude marketplace is "Structured credit insights and analytics," but Morningstar says that clients using the connector can explore cross-asset coverage "including funds, equities, and beyond." Cross-asset here means spanning more than one type of investment. Morningstar adds that this coverage is enhanced by forward-looking insights from its global analyst teams.